A game studio keeps one Amplitude project per title. Its producer, Hyun-woo, wants Claude working on the two live games only, and when a dashboard changes he wants to tell whether Claude or a teammate made the edit.

A dedicated Amplitude user solves both problems in Claude Tag. With the **Sign in to Amplitude as Claude** route, which serves organizations in Amplitude's US data center, Claude acts with the roles and project access of the user who signed in. If that user exists only for the connector, Claude is limited to the projects the user is added to, and Claude's activity in Amplitude traces back to one account.

Hyun-woo's admin creates the user in Amplitude, adds it to the two live projects and no others, and signs in as that user when adding the connector.